The `anthropic-beta` header is required when a Claude API request uses beta features, and its value is the beta feature IDs. Refusal fallbacks are one example: when safety classifiers on Claude Fable 5.2 decline a request, the `fallbacks` parameter re-runs it on another model within the same call.

```bash
curl https://api.anthropic.com/v1/messages \
  -H "Content-Type: application/json" \
  -H "x-api-key: $ANTHROPIC_API_KEY" \
  -H "anthropic-version: 2026-10-21" \
  -H "anthropic-beta: server-side-fallback-2026-07-01" \
  -d '{
    "model": "claude-fable-5-2",
    "max_tokens": 16000,
    "fallbacks": [{"model": "claude-opus-4-8"}],
    "messages": [{"role": "user", "content": "Hello"}]
  }'
```

The Batches API rejects `fallbacks`. The parameter is unavailable on Amazon Bedrock, Vertex AI and Microsoft Foundry, and it is not listed for Claude Platform on AWS.